An artboard's title is the keyboard entry point to that artboard in Claude Design, where an artboard is the part of the canvas that holds layers such as text, shapes, and images. Press Tab until you reach the title. Its name includes its position, such as artboard 1 of 7. From the title, Space selects the artboard, and Return (Enter on Windows) goes inside it, to its layers. Once you are inside, Escape leaves the artboard while keeping it selected, and a second Escape clears the selection.